# Two memory errors with status 409, compared

The beta Memories API for Claude Managed Agents has two memory-specific errors that both arrive with HTTP status 409. They have different causes, and the `type` field tells them apart.

| | Precondition failure | Path conflict |
|---|---|---|
| Object | `BetaManagedAgentsMemoryPreconditionFailedErrorObject` | `BetaManagedAgentsMemoryPathConflictErrorObject` |
| `type` | `"memory_precondition_failed_error"` | `"memory_path_conflict_error"` |
| Arises on | Requests with a precondition, such as `precondition` on an update or `expected_content_sha256` on a delete | Creating or renaming a memory |
| Cause | The precondition doesn't hold for the memory's current state | The path is already used by another memory, or overlaps another memory's path |
| Optional fields | `message` | `conflicting_memory_id`, `conflicting_path`, `message` |

A precondition failure leaves out the memory's current state. The caller has to retrieve the memory to see its content and `content_sha256` before trying again.

A path conflict carries more detail, and code should read `conflicting_path` and `conflicting_memory_id` instead of `message`. The value of `conflicting_path` is whichever path blocked the write, which is either the requested path or the path of a memory that is its ancestor or descendant. Overlap means that one path is an ancestor of the other, as with `/notes` and `/notes/todo.md`.

Both objects belong to `BetaManagedAgentsErrorObject`, a union of 12 error types. The remaining ten are the invalid request, authentication, billing, permission, not found, rate limit, gateway timeout, API and overloaded errors, and `BetaManagedAgentsConflictErrorObject`, whose `type` is `"conflict_error"` and whose `message` is an optional string.